`bash_code_execution_tool_result` and `code_execution_tool_result` are both Claude API response blocks that carry the output of code run in the sandboxed code execution container. They differ in when they can appear. The second type becomes possible when another tool in the same request lists code execution in its `allowed_callers`, which web search versions from `web_search_20260209` onward do by default. A response parser that reads execution output should recognize both type names.